**Overriding configuration per browser tool in the Claude Messages API**

Config overrides in the Claude Messages API's browser toolset are defined tool by tool, with a dedicated object for each. Overrides for `left_click` use `BrowserLeftClickConfig`, and those for `left_click_drag` use `BrowserLeftClickDragConfig`. The press and release tools, `left_mouse_down` and `left_mouse_up`, have `BrowserLeftMouseDownConfig` and `BrowserLeftMouseUpConfig` respectively. For the tab-listing tool `list_tabs`, the object is `BrowserListTabsConfig`.